An online poker community accepts adults only, but its developer copied an example list of unsafe categories for Claude that has no entry about age. He has started writing a separate script to search posts for phrases such as "my homeroom teacher".

Claude's content moderation does not depend on a fixed list. The unsafe categories, which are the kinds of content that the application wants flagged, can be customized to fit its specific needs. A website that wants to prevent minors from creating content could add "Underage Posting" to its categories. In Python the categories are plain strings in a list, so the change is one added line:

```python
unsafe_categories = [
    "Hate",
    "Non-Violent Crimes",
    "Violent Crimes",
    "Underage Posting",
]
```

The developer passes this list into the moderation prompt, where age sits beside the other concerns that the community has chosen.